**Q: How do I see what Claude has saved about me? My settings have a "Generate memory from chat history" option, if that matters.**

It does matter, because that setting in the updated Settings layout means you're on Claude's legacy memory experience. To view your saved memory, go to Settings > Your Claude and select "Open" or "Manage" next to Claude's memory. Keep one exception in mind: what you see there doesn't include Claude Duet's working notes. Those notes are removed by deleting your Claude Duet data. Legacy memory users who still have the older Settings layout use a different path, Settings > Capabilities and then "View and manage memory."